**The first migration step for organizations without 30-day retention**

Before editing a model ID or any request code, some organizations moving from Claude Opus 5 to Claude Fable 5.2 need to turn on 30-day retention for the workspace or check their eligibility with their Anthropic account team. This comes first because, on the Claude API, a Claude Fable 5.2 request from an organization or workspace lacking 30-day retention returns a 400 `invalid_request_error`. The step applies to organizations that have a legacy zero data retention arrangement, known as Legacy ZDR, which covers Claude Opus 5 but covers Claude Fable 5.2 only with Anthropic's express authorization.